Three sampling parameters trigger a 400 error when sent to Claude Sonnet 5 through the Claude API: `temperature`, `top_p`, and `top_k`. Setting any one of them is enough to make the request fail. The restriction is new for Sonnet-class models, so an integration written for an earlier Sonnet model may still be sending these fields. Migration to Claude Sonnet 5 means removing all three from the request.